**Reading a project document's full text with the Claude Compliance API**

*Question:* I'm building a tool on the Compliance API and I have the ID of a document that someone added to a project. How do I pull the actual text of that file?

*Answer:* Call the Compliance API's "Get project document content" endpoint, which is a GET request on this path:

```
GET /v1/compliance/apps/projects/documents/{document_id}
```

Put the document's ID in place of `{document_id}`. Each call targets exactly one project document and returns detailed information about it. The text you are after comes back in the response's `content` field, next to the filename, the creation time and details about who created it.